**Q: Where do I set proxy ports for sandboxed network requests in the TypeScript Agent SDK? Need HTTP, maybe SOCKS too.**

Both live in `SandboxNetworkConfig`, the `network` object inside the `sandbox` option of `query()`. `httpProxyPort` sets the HTTP proxy port for network requests, and `socksProxyPort` sets the SOCKS proxy port. Each is an optional `number` that defaults to `undefined`.

```typescript
options: {
  sandbox: {
    enabled: true,
    network: {
      httpProxyPort: 8080,
      socksProxyPort: 1080
    }
  }
}
```

The port numbers above are examples, so substitute your own. These network settings apply to sandboxed Bash commands when `enabled` is `true` in the parent `SandboxSettings`, and they do not restrict the WebFetch tool.